During a maintenance review, the developer of a chess-coaching site finds that every Claude API call to Claude Sonnet 4.6 specifies how many tokens the model should spend reasoning. The calls succeed, and he wonders whether to leave them alone or copy the pattern into a new Claude Opus 4.6 feature.

The pattern is extended thinking, `thinking.type: "enabled"` with `budget_tokens`. On the Claude API's Messages API it is deprecated on both Claude Opus 4.6 and Claude Sonnet 4.6. Keeping it is reasonable only as a way to maintain existing code until migration, and Claude 4.7 and later models return a 400 error for it.

Adaptive thinking is the recommended replacement. To move, he removes `budget_tokens`, sets the thinking type to `"adaptive"`, and picks an effort level, which controls depth and cost. The new feature should begin there.